**`build-report-lite.mjs` as a model for escaping**

`build-report-lite.mjs`, a report script in the `claude-api` skill's eval tooling, passes every value through one escape function, and a script that generates a hand-written eval or hillclimb page should do the same. Escaping applies to text and to attributes equally. JSON embedded in a `<script>` block needs two further steps:

- Write each `<` as `\u003c`.
- Render values with `textContent`, never `innerHTML`.

```js
cell.textContent = value;   // never cell.innerHTML = value
```